The bad actor ranking is the batch mode of the breakdown-diagnosis skill in the Claude for Manufacturing plugin. It is built as a mode of that skill, not as a separate report. The skill's normal mode looks deeply at one asset and asks "What is wrong with this machine, right now?" for a technician holding a wrench. Batch mode asks "Which machines are hurting us most, over time?" and ranks every asset for a maintenance manager holding a budget.